Company approval for Enterprise Frontier Safeguards is required of a Claude Platform vendor that lets its customers (end customers) apply to Anthropic for zero data retention (ZDR). A vendor that doesn't have it must apply for Enterprise Frontier Safeguards. The requirement stops at approval, so setting the program up is not necessary. It also doesn't block the Platform Zero Data Retention terms, which the vendor can accept before the approval arrives.